Before a planning meeting, Hana, a technical lead at a game studio, has to tell her team which of their Claude-based helpers could swap tools in and out during a session while keeping cached work. The answer depends on the model each helper runs on.

Anthropic's Claude changelog listed the models when it announced mid-conversation tool changes on July 24, 2026. As of that date the feature was in beta on four of them: Claude Fable 5, Claude Mythos 5, Claude Opus 5, and Claude Opus 4.8. The feature lets an API developer add or remove tools from one turn to the next with the prompt cache left intact. Hana checks each helper's model against those four names, and for the ones that match, her team sends the `mid-conversation-tool-changes-2026-07-01` header with its requests. She also notes for the meeting that the feature was announced as a beta.